**Q: I'm studying for the bar and keep getting the same kinds of questions wrong. Am I right that the Law Student plugin for Claude can keep track of that?**

Yes. The Claude marketplace listing for Law Student describes a skill named `bar-prep-questions` that tracks misses and comes back to patterns. Its questions can be MBE (Multistate Bar Examination) questions or essay questions, and they are targeted at the student's weak subjects and bar jurisdiction. The listing says the skill is meant for use when the user says phrases such as "bar prep", "MBE questions" or "practice essay".